Two colleagues at a mid-sized bank compare needs. Mei is preparing a company for sale and must draft marketing documents and a list of possible acquirers. Daniel covers listed companies and writes up results each quarter.

Claude for Financial Services, in the repository anthropics/financial-services, has a vertical plugin (a bundle of skills and commands) for each. Mei needs investment-banking, which adds CIMs (Confidential Information Memorandums), teasers, process letters, buyer lists, merger models and deal tracking. Daniel needs equity-research, which adds earnings notes, initiations, model updates, and thesis and catalyst tracking.

Both should install the core financial-analysis plugin first, since it holds the shared modeling skills and data connectors. In Claude Code they then run:

```bash
claude plugin install investment-banking@claude-for-financial-services
claude plugin install equity-research@claude-for-financial-services
```

What these tools draft is work product for review by a qualified professional.